To let Claude Code sign in to Microsoft Foundry with a key, first find the key: it is the **API Key** value under **Endpoints and keys** on your resource in the Microsoft Foundry portal. Copy it and put it in your shell environment in place of the placeholder. A PowerShell user runs:

```powershell
$env:ANTHROPIC_FOUNDRY_API_KEY = "your-azure-api-key"
```

A Bash or Zsh user runs:

```bash
export ANTHROPIC_FOUNDRY_API_KEY=your-azure-api-key
```

Either way, the variable that carries the key is `ANTHROPIC_FOUNDRY_API_KEY`.